Environment and configuration work is represented by six tool names in one Claude marketplace listing for a QA platform. Five of the six start with "get": `get-eaas-config`, `get-branch-specific-endpoint-config`, `get-git-folder-mapping`, `get-bunnyshell-workflow-job-logs` and `get-ephemeral-environment-status`. The sixth is `destroy-ephemeral-environment`. The listing that offers these tools to Claude is TestChimp MCP, which is used to plan, write, run and maintain tests.